Worried about breaking long jobs, the developer of a construction-tender tracker plans to keep a side copy of every web lookup before asking the API for slimmer responses. Her fear is that a follow-up request will need material that was stripped out.

That side copy is unnecessary with Claude's web search tool in the Messages API. On `web_search_20260318` and later, `"response_inclusion": "excluded"` removes only the search call and result pairs that a completed code execution call in the same response has consumed. Two kinds of result always come back whole: those from searches Claude called directly, and those from code execution calls that paused before finishing. The API returns them in full so they can be sent back in the next request.

Her tracker, built on `claude-opus-5-6`, can set `"excluded"` and pass the returned blocks along when it continues the conversation.